Every request from a recipe app's server fails with a 403 `permission_error`, although its hand-written IAM policy allows `aws-external-anthropic:CreateInference` on Claude Platform on AWS.

The error message names the denied action. Any principal calling the API, with SigV4 or an API key, also needs `sts:GetWebIdentityToken` and `sts:TagGetWebIdentityToken`, because the gateway calls AWS STS as that principal to get a JWT it forwards to Anthropic. The AWS managed policies `AnthropicFullAccess`, `AnthropicLimitedAccess` and `AnthropicReadOnlyAccess` already include both actions, as does administrator access. A custom policy must grant them itself, with statements like these:

```json
[
  {
    "Effect": "Allow",
    "Action": "sts:TagGetWebIdentityToken",
    "Resource": "*"
  },
  {
    "Effect": "Allow",
    "Action": "sts:GetWebIdentityToken",
    "Resource": "*",
    "Condition": {
      "ForAnyValue:StringEquals": {
        "sts:IdentityTokenAudience": [
          "https://api.anthropic.com",
          "https://platform.claude.com"
        ]
      },
      "StringEquals": {
        "aws:CalledViaLast": "aws-external-anthropic.amazonaws.com"
      }
    }
  }
]
```

These go in the policy's `Statement` array. The condition permits `sts:GetWebIdentityToken` only when the gateway makes the call and names one of Anthropic's two audiences.